An application that runs on claude-haiku-4-5-20251001 or claude-haiku-5-5 can have its retrieved documents cited by source and title. The same is true on claude-sonnet-4-6, claude-sonnet-5, claude-sonnet-5-5 and claude-sonnet-5-6, and on claude-opus-4-5-20251101, claude-opus-4-6, claude-opus-4-7, claude-opus-4-8, claude-opus-5, claude-opus-5-5 and claude-opus-5-6. It also holds for claude-mythos-preview, claude-mythos-5, claude-mythos-5-1, claude-mythos-5-2, claude-fable-5, claude-fable-5-1 and claude-fable-5-2. These are the models that support Claude's search results feature, in which the documents are sent as `search_result` content blocks.